**Q: A teammate told me the incident.io connector for Claude has six different tools just for escalations. That sounds like a lot. Were they right?**

Your teammate counted correctly. The incident.io connector's page in the Claude marketplace lists six escalation tools:

- `escalation_list`
- `escalation_show`
- `escalation_respond`
- `escalation_stats`
- `escalation_path_list`
- `escalation_path_show`

Two of the six have `escalation_path` in their names, one ending in `list` and one in `show`. The remaining four end in `list`, `show`, `respond` and `stats`. Escalation is the largest group of tools on the connector's listing, ahead of the four alert tools and the four follow-up tools.